Oluwaseun, a front-end developer at a logistics firm, is writing a custom React application on Databricks. He has the data, but he is unsure how to lay out the overview page, which charts and tables to show, and where a chat assistant for data questions should go.

The `databricks-app-design` skill, part of the Databricks plugin for Claude, addresses this design stage. It is for designing the UX of data screens in custom-code Databricks Apps built with AppKit/React. The screens it names are KPI/overview pages, reports, charts, tables, and Genie/chat data assistants.

The skill maps those designs to concrete AppKit components, so his overview page, charts, tables and chat assistant are tied to specific components. Its scope is custom-code apps, which is what he is building.